**The Claude in Chrome section of `claude doctor`**

`claude doctor`, Claude Code's diagnostic command, gained a Claude in Chrome section in version 2.1.353 (December 18, 2026). The section shows when your organization's policy disables Claude in Chrome, and it names the policy key responsible. Run the command from a terminal to see it:

```bash
claude doctor
```